**Q: Which numbers do I get per user from `user_usage_report`? And what's the default sort?**

Every row from the legacy `GET /v1/organizations/analytics/user_usage_report` endpoint carries these metrics:

- `uncached_input_tokens`: uncached input tokens processed
- `cache_creation`: input tokens for cache creation
- `cache_read_input_tokens`: input tokens read from the cache
- `output_tokens`: output tokens generated
- `total_tokens`: the count across all token types
- `requests`: API requests in the row's scope
- `server_tool_use.web_search_requests`: web search requests made

The default `order_by` sorts on `total_tokens`, so without that parameter the ranking reflects all token types together. This Claude API report is for organizations on a Claude Enterprise plan, using an API key with the `read:analytics` scope. New integrations should use `GET /v1/organizations/analytics/usage`.